An estimator's approval of a part's design belongs to one drawing revision. When a customer sends a new revision, the old approval cannot be used to price the changed lines; they need a fresh estimating model, a fresh geometry estimate and a second confirmation before hours and price are worked out. Claude for Manufacturing builds this rule into its rfq-to-quote skill, which re-runs step 7 (the design step) for every line the revised drawing touches and stops again at Gate 3, the estimator's design sign-off.